A backend engineer at a language school wrote the service that signs each request before a student enters a video lesson in the browser. Joins now fail with several different numbers, and he suspects his signing code.

The Zoom plugin for Claude, in Anthropic's knowledge-work-plugins repository, lists three signature errors in its error-code reference for the Zoom Meeting SDK for Web, each pointing to a different part of the JWT signature:

- `3705` SIGNATURE_EXPIRED: the JWT signature has expired. Generate a new signature with a valid `exp`.
- `3708` ROLE_ERROR: the role in the signature is incorrect. Use role 0 for a participant or role 1 for the host.
- `3712` SIGNATURE_INVALID: signature verification failed. Check the SDK secret and verify how the signature is generated.

For his lessons, a student joining as a participant gets role 0, and a teacher acting as host gets role 1.